Trimming the test list feels thrifty to the developer of a furniture-assembly help bot on the Claude API, and one borderline model tier is the obvious cut. He reasons that an unneeded test wastes money while a skipped one costs nothing.

The two mistakes are unequal, which is why the cost-plausibility screen for a model × effort search is one-sided. If the tier is kept wrongly, the loss is small: its entry probe is its cheapest cell, at low effort, and a fail prunes a whole effort column, because lower tiers are presumed to fail at that effort too. If the tier is excluded wrongly, nothing signals the error. Only the on-fail extension trigger can catch it, and that fires only when the top row's low cell fails and the row's passing cells price near the excluded tier.

Being in doubt, he keeps the tier in the grid.